Two needs were addressed in Claude Code on April 2, 2025: reading code changes more easily and managing the permissions of tools. For readability, version 0.2.26 added a diff display that worked at the word level. For tool permissions, that same release of Claude Code supplied a new slash command, which was named `/approved-tools`.